**Q: If I revoke a Claude API key by mistake, I assume I can just call the enable endpoint to get it working again?**

A: That assumption is wrong. Revoking is permanent: the Revoke API Key endpoint turns an API key off for good, and this can't be undone.

```
POST /v1/organizations/api_keys/{api_key_id}/revoke
```

The Enable API Key endpoint turns a *disabled* key back on. When there is any chance you will want the key again, use `POST /v1/organizations/api_keys/{api_key_id}/disable` instead, which turns the key off only until it is enabled again. Reserve revoke for keys you intend to shut off permanently.